The founder of a biotech startup is about to fund her company's first phase 2 trial and asks what, besides paying the bills, will land on her team.

Her company is the study sponsor, and the clinical-trial-protocol skill in Anthropic's anthropics/healthcare repository lists that role's duties in its guidance for protocol Section 10.5, "Key Roles and Study Governance". The sponsor holds overall oversight and provides funding. It makes regulatory submissions: the IND for a drug or IDE for a device, safety and annual reports, and amendments. It runs monitoring and quality assurance, data management (the electronic case report form, or eCRF, and the database), and safety reporting. It also provides study supplies and site support. At closeout it handles the final report, results posting and archiving. The skill's README notes that generated protocols are not medical, legal or regulatory advice.